`CLAUDE_CODE_ENABLE_GATEWAY_MODEL_DISCOVERY` fills Claude Code's `/model` picker from your gateway's `/v1/models` endpoint when set to `1`. It applies when `ANTHROPIC_BASE_URL` points at an Anthropic-compatible gateway, and it is off by default. Discovery doesn't bypass restrictions: an `availableModels` allowlist that the session receives still filters the discovered models.

```bash
export CLAUDE_CODE_ENABLE_GATEWAY_MODEL_DISCOVERY=1
claude
```